**Q: My marketplace error in Claude Code reads "is added but ignored (see the debug log)" with no reason. I figure removing it and adding it back will clear that?**

Removing it is right, but adding it back under the same name is refused again. When `(see the debug log)` appears in place of a reason after `is added but ignored`, Claude Code is refusing the marketplace's name. One example is another spelling of a name reserved for official Anthropic marketplaces. The debug log names the entry involved.

Remove the marketplace, which is the catalog your plugins were installed from. If the line includes `Remove it:`, use the command that follows those words. Note that `claude plugin marketplace remove <name>` also uninstalls the plugins that came from that marketplace.